After months of approvals and contract reviews, Kwame, who runs legal operations at a logistics company, suspects the written AI rules describe a company that no longer exists. He doesn't want to reread every file to confirm it. The ai-governance-legal plugin from Anthropic's claude-for-legal repository calls this mismatch policy drift and sweeps for it with:

```
/ai-governance-legal:policy-monitor
```

The sweep looks across three kinds of saved work: AI impact assessments (AIAs), results from use case triage, and vendor reviews. From these it finds where the AI governance policy no longer matches practice. The `policy-monitor` agent also proposes updates. Those proposals are drafts, like all the plugin's output, so a lawyer on Kwame's team reviews them and decides what to adopt.